**Q: Peek panel says `waiting 3m`, but the row shows `25m`. Which is correct?**

Both are, because they measure different things. In Claude Code's agent view (`claude agents`, research preview), the peek panel opens when you press `Space` on a selected row. For a session that's waiting on you, it shows a line such as `waiting 3m` below any linked pull requests, which tells you how long the session has been waiting for your input.

The number at the right edge of the row is the session's age, counted from when the session started. Your session began 25 minutes ago and has spent the last three of them waiting on you.